**On our team every config change goes through review. After a security check of a Claude Managed Agent in Claude Code, what do we have to roll back or approve?**

There is nothing to roll back. `/claude-api managed-agents-secure`, a subcommand of the `claude-api` skill bundled with Claude Code, only reads. It checks a Claude Managed Agents (beta) deployment against the guide "Secure your Managed Agents deployment" and leaves everything as it was.

You get a report with three kinds of content:

- the settings that should change, each paired with a recommended value
- questions that nobody but you can answer
- a statement of what the skill did not read

Applying the recommendations is a separate step on your side, so they can go through your normal review.